Base pricing for Claude Opus 5.5 is quoted per MTok, meaning per million tokens. Input costs $4 / MTok and output costs $20 / MTok, so an output token is five times the price of an input token. The Batch API applies a 50% discount to both directions, which works out to $2 / MTok for input and $10 / MTok for output.